**I'm new here and was assigned `AnthropicLimitedAccess` on Claude Platform on AWS. What can I do with it, and does it get me into the Claude Console?**

You have everything in `AnthropicInferenceAccess`, which means synchronous and batch inference plus the `Get*` and `List*` read wildcards. On top of that, you have all Claude Managed Agents actions: agents, sessions, environments, vaults, memory stores, webhooks and self-hosted environment work.

Console access is not automatic. Opening the Claude Console requires the IAM action `AssumeConsole`, and `AnthropicLimitedAccess` allows it only under a condition. The `AnthropicLimitedAccess` entry in the AWS Managed Policy Reference is the place to check that condition. By comparison, `AnthropicFullAccess` allows `AssumeConsole` through its `aws-external-anthropic:*` grant.